A recipe-planning app already keeps its tool definitions as hand-written JSON Schema. Its developer starts writing the call-execute-repeat loop by hand, believing that the SDK's automatic loop would mean redoing every schema in a validation library.

That rewrite isn't needed. The tool runner in the Claude API SDKs, a beta helper that calls the API, executes tool functions and feeds results back until Claude stops calling tools, does not require Zod or Pydantic. In TypeScript, `betaTool()` accepts raw JSON Schema. In Python, `@beta_tool` does too. The other SDKs with a runner (Java, Go, Ruby, PHP and C#) use plain structs, maps or classes.

The existing schemas for tools such as a pantry lookup can therefore be passed as they are in TypeScript or Python. Avoiding those libraries is no reason to drop to a manual loop.